An event planner paid a florist through a payment app and has only a business nickname, with no tax paperwork. She wants to know what she must gather before filing. The year-end 1099 example in the tax-season-organizer skill, from Anthropic's Small Business plugin, covers this case with sample 2024 data.

The example counts the IRS W-9 form as on file when an EIN is recorded in QuickBooks. Contractors without one go on a "Missing W-9 action list," introduced with "These contractors must provide a W-9 before you can file." Two sample payees land there: Bob Nguyen, paid USD 1,030, and Northwind Design, paid USD 2,100 via PayPal only. Northwind Design's full legal name is unknown, so the name has to be obtained first and then the W-9. The list links the form at https://www.irs.gov/pub/irs-pdf/fw9.pdf.